**A rubric left in the working directory**

A scoring rubric sitting where a Claude agent's bash or code-execution tool can open it is exposed, whatever the prompt tells the agent about ignoring it. The same goes for expected outputs in a mounted container fixture, reference answers in the system prompt, or any of these inside a readable tool result. Instructions do not close those routes; only the structure of the setup does. The rule is ground-truth isolation: such material lives in the grader and nowhere the tested model can reach.